Avoiding a fresh negotiation every time Anthropic releases something new was one of Syracuse University's goals, according to Chief Digital Officer Jeff Rubin, along with giving the whole university access to each release. At the time of his interview with Anthropic the arrangement meant to achieve this was still being worked out between the two organizations. Rubin called it a consumption-based licensing model.